**Our documents vary wildly. How do we get numbers for our own files?**

*We handle everything from one-line memos to dense appendices, so an average per page tells me little about the Claude API bill.*

Use token counting, which lets you estimate the cost of the specific PDFs you plan to send to Claude. It suits your case because a PDF's token count depends on how much text is extracted and how many pages there are, both of which differ from file to file. The general figures are a typical 1,500–3,000 text tokens per page, varying with density, and a maximum of 1,568 visual tokens per page image. Standard API pricing applies to the tokens, without additional PDF fees.